**Managing 3B users, roles, and service accounts from Claude**

Users, roles, and service accounts in a 3B tenant can be managed through a conversation with Claude. The available tools include `create_role` and `delete_role`, `create_user_group` and `delete_user_group`, and `deactivate_user`. Also on the list are `create_service_account`, `create_service_account_federation`, `delete_service_account_federation`, and `delete_oidc_provider`. Actions that change or delete data are flagged so that Claude asks first. All of these tools belong to the Tines 3B connector in the Claude marketplace.